**My understanding is that the Productboard connector is useful to engineers too, inside Claude Code. Have I got that right?**

Yes, the connector's marketplace listing describes that use. According to the listing, engineers working in Claude Code build from the current spec, so that what gets built matches what the team agreed. Productboard is the product management platform where teams write those specs, alongside capturing customer feedback and planning features and initiatives, and the connector lets Claude work directly with that data. The usual limits still hold for engineers: Claude sees only what the user can see in Productboard, and a workspace admin needs to turn on MCP access first.